Code Mode sessions in Claude Code have limits on where they can go after they start. Code Mode is the experimental feature in which Claude writes JavaScript that makes several tool calls in one step. A session that uses it can't be moved to the Desktop app, and it can't be turned into a background session. The `/fork` command also can't start a background copy of the session.